The ticket says "connect seat-map server to Claude," and an engineer at a concert ticketing company is deciding whether to close it. The configuration has been applied, and an Owner reports that the new entry was added in claude.ai. Nobody has asked Claude about a seat yet.

Serving another server through a Claude Enterprise MCP (Model Context Protocol) tunnel involves two additions: a route in the tunnel stack, which maps a name to the server's internal URL, and a custom connector in claude.ai, whose URL starts with that route name. The way to confirm that the route works is to test the tunnel with a tool call once both are in place.

For the seat-map server, that means a tool call through the new connector, such as looking up the seats for one event. The engineer runs that test before closing the ticket.